Firmware for a fleet of smart thermostats rolls out in waves, and each wave reports separately. Two reports piled up while Claude was checking something else, and the developer's queue would emit one block per report.

Async tools on the Claude Messages API allow one result for each call in a `user` message. After a call's first answer with `status: "running"`, pending late outputs of that call are joined into a single `tool_result` block. The block takes the `status` of the newest output, and text outputs are separated by a line break:

```json
{
  "type": "tool_result",
  "tool_use_id": "toolu_03",
  "content": "Job 5: wave 1 updated 500 devices.\nJob 5: wave 2 updated 480 devices. Still running.",
  "status": "running"
}
```

Had the second report ended the rollout, the block would be a final result. One join is ruled out: a late output must not be combined with the call's first running result.